**Q: We're a registered investment adviser. My understanding is that Anthropic steers firms like ours toward Enterprise for Claude for Financial Advisors. Is that correct, and why?**

That is correct. For registered investment advisers using the Claude for Financial Advisors plugin, Anthropic recommends Enterprise plans. The reason it gives is audit logs, which support recordkeeping. In Anthropic's own words: "We recommend Enterprise plans for registered investment advisers, for the audit logs that support recordkeeping." The statement is phrased as a recommendation, and it is addressed specifically to registered investment advisers. The plugin itself bundles advisor skills with connectors to portfolio platforms, CRMs, and planning tools.